**How should I word a request for a grant report draft?**

*I'm new to this and never know what to type. We have Claude for Nonprofits in Claude Cowork and a report due to a funder. Is there a good starter message?*

Here is a sample prompt for the /grant-reporting skill. Replace the bracketed word with your funder's name:

```
We owe [funder] a report on our grant. Can you draft it using their form, show the source of every figure, and leave a placeholder where a number is missing? I'll write the reason for any line where we spent more than we planned.
```

It asks for the funder's form, sourced figures and marked gaps, and it keeps overspending explanations with you. Share the report form, award letter, outcomes and spending by budget line along with it.